**Q: Server-side compaction on the Claude API: identifier and header?**

The identifier is `compact_20260112` and the beta header is `compact-2026-01-12`, as given in the Claude Cookbook context engineering notebook published on March 20, 2026. Both carry the same date, written without separators in the identifier and with hyphens in the header. Compaction is the feature that summarizes a long conversation on the server once it crosses a token threshold, then continues from that summary. Do not mix its header up with `context-management-2025-06-27`, which is the beta header for tool-result clearing (`clear_tool_uses_20250919`), a different feature that removes old tool output.